# Code review: permission rules that block Monitor watches in Claude Code

**The change.** A teammate wants Claude to open WebSocket watches with the Monitor tool unprompted, while still confirming file deletions. The proposed rules, listed by type:

```text
allow:  Monitor
ask:    Bash(*)
```

**Comment 1: the ask rule wins.** A rule covering every Bash command, whether written `Bash` or `Bash(*)`, also covers `Monitor` calls that open a WebSocket. On v2.1.319 or later you'll be asked to approve each such watch in spite of the allow rule.

**Comment 2: most workarounds fail.** Neither an allow rule, a `PreToolUse` hook, `bypassPermissions` mode, nor the auto mode classifier can give that approval for you. A `PermissionRequest` hook can. In `dontAsk` mode, or anywhere else nobody can answer, the watch is denied.

**Comment 3: moving it to deny is stricter still.** A `Bash(*)` deny rule present at session start removes the Monitor tool altogether. Added mid-session on v2.1.319 or later, it makes the next call fail with `Permission to use Monitor has been denied: it runs code as Bash does, and a rule denies Bash.`

**Comment 4: the allow rule doesn't hold in auto mode.** While auto mode is active, Claude Code sets aside allow rules naming `Monitor`, together with other broad allow rules, and the classifier reviews Monitor commands as it would Bash commands. Commands that Monitor runs follow Bash's `allow` and `deny` patterns.

**Requested fix.** Narrow the ask rule to the commands in question:

```text
allow:  Monitor
ask:    Bash(rm *)
```